**Is it worth telling Claude how many duplicates there were?**

*When `old_str` in a `str_replace` call appears in several spots, I currently send back "failed". Should I say more? This is Claude's text editor tool on the Messages API.*

Yes. Return a `tool_result` with `"is_error": true`, and follow the example message, which gives the number of matches and asks for more context so that the match becomes unique:

```json
{
  "type": "tool_result",
  "tool_use_id": "toolu_01A09q90qw90lq917835lq9",
  "content": "Error: Found 3 matches for replacement text. Please provide more context to make a unique match.",
  "is_error": true
}
```

Substitute the real count for 3. `old_str` is the text that `str_replace_based_edit_tool` asks you to replace, and a replacement should match exactly one location to avoid unintended edits. Several matches therefore call for an error, not an edit.